Class composition in the Claude Java SDK means declaring fields whose types are other classes. For structured outputs (Claude responses that follow a JSON schema), each such field turns into a sub-object keyed by the field's name:

```java
static class A {
    public String a;
}

static class B {
    public String b;
}

static class Composed {
    public A composedA;
    public B composedB;
}
```

A schema derived from `Composed` yields `{"composedA": {"a": "hello"}, "composedB": {"b": "world"}}`. The outer keys are the field names `composedA` and `composedB`, not the class names.